The `/process-doc` skill in Anthropic's Operations plugin gives Claude two extra instructions that apply when a knowledge base connector is connected. The skill refers to that connected tool by the placeholder `~~knowledge base`. First, Claude is told to search for existing process documentation so that it can update it rather than duplicate it. Second, Claude is told to publish the completed standard operating procedure (SOP) to the user's wiki.